Whatever she asks about, whether a lesson plan, a recipe conversion or a letter to her landlord, Helen finds herself adding the same two lines to her Claude messages: check with me before diving in, and keep it short.

These wishes are not tied to one kind of task, so custom instructions are the right place for them. Custom instructions are preferences about how Claude works with a person in general, and they apply universally to everything Claude does for that person. Helen can write hers as "ask clarifying questions before starting" and "keep explanations concise".

That universal reach also marks what to leave out. A rule meant only for her lesson plans should not apply to the landlord letter, so it fits better in a Claude skill, a packaged approach that is specific to one type of work and activates only when relevant.